Linked billing, the beta feature that charges Claude usage in a partner's product to a customer's own Claude Platform organization, changes who is billed, while the requests themselves run in the partner's organization. As a result, the customer's data retention settings, including zero data retention, don't apply to them. Anthropic tells customers not to link if they need HIPAA, FERPA, or customer-managed encryption key (CMEK) coverage for this usage.